**Q: We deploy Claude for M365 through an LLM gateway and want connectors. I figured MCP calls would pass through an Anthropic proxy, so our servers need no changes. Correct?**

That proxy, `mcp-proxy.anthropic.com`, belongs to deployments with Claude account sign-in on the Anthropic API. Yours is a third-party (3P) deployment, as are Amazon Bedrock, Vertex AI, and Microsoft Foundry setups. In 3P, the add-in's task pane calls the remote MCP servers listed in `mcp_servers` directly from the user's machine.

Two things follow. Each server's URL must be on your network allowlist, and each server must allow CORS (cross-origin requests) for `https://pivot.claude.ai`. If a server uses OAuth sign-in, the same applies to its authorization server.